The office manager of a landscaping firm spends her day on customer records, email, appointments, shared documents and complaints. She wants to know which of those everyday tools Anthropic's small-business plugin recognises, and whether any is favoured.

None is favoured. The plugin's connector-neutrality file, `shared/connector-neutrality.md`, treats connectors (links to outside tools) in the same category as peers. For customer and productivity work it lists:

- CRM: HubSpot, Monday.com, Salesforce, Zoho CRM
- Lead data and enrichment: Apollo, Clay
- Mail: Gmail, Microsoft 365
- Calendar: Google Calendar
- Files: Google Drive, Microsoft 365
- Support: Zoho Desk

Microsoft 365 is listed under both mail and files. Calendar and support each have a single connector in the table. Names within a category run alphabetically, so HubSpot coming before Zoho CRM says nothing about preference.